In a Python study-planner for chess students, the coach's screen should scroll with Claude's activity, and the lesson archive should store one complete reply per step. The developer assumes this takes two requests, one live and one for the record.

One streaming run of the Python SDK tool runner (beta), the helper that executes tools as Claude calls them, covers both. When the runner is created with `stream=True`, looping over it yields `BetaMessageStream` objects. Iterating such an object gives its events, and `get_final_message()` returns the accumulated message for that turn. Below, `find_opening` is the app's tool, defined with the `@beta_tool` decorator:

```python
client = anthropic.Anthropic()
runner = client.beta.messages.tool_runner(
    model="claude-opus-5-6",
    max_tokens=1024,
    tools=[find_opening],
    messages=[{"role": "user", "content": "What follows 1. d4 Nf6?"}],
    stream=True,
)

archive = []
for message_stream in runner:
    for event in message_stream:
        print("event:", event)
    archive.append(message_stream.get_final_message())
```